**Q: Must I fill in every setting on the clear-tool-uses edit, and can I reuse the compaction flag we already send? This is C# against the Claude API.**

No to both. `Trigger`, `Keep` and `ClearAtLeast` on `BetaClearToolUses20250919Edit` are all optional. The flag for this context editing request is `context-management-2025-06-27`; `compact-2026-01-12` belongs to `BetaCompact20260112Edit`. Context editing is beta, so it uses `client.Beta.Messages.*` and `Anthropic.Models.Beta.Messages`. With all three settings present:

```csharp
var response = await client.Beta.Messages.Create(new MessageCreateParams
{
    Model = "claude-opus-5-6",
    MaxTokens = 4096,
    Betas = ["context-management-2025-06-27"],
    ContextManagement = new BetaContextManagementConfig
    {
        Edits = [new BetaClearToolUses20250919Edit
        {
            Trigger = new BetaInputTokensTrigger(30000),
            Keep = new BetaToolUsesKeep(3),
            ClearAtLeast = new BetaInputTokensClearAtLeast(5000)
        }]
    },
    Messages = [ new BetaUserMessageParam { Content = "Summarize the build logs." } ],
});
```